One turn late: that is when a bike-share rebalancing agent on `claude-haiku-5-5` receives its reminder to seek planning advice. The developer set the value to 2 and compared it with the current turn at the bottom of the loop, so the message reached the model before turn 3.

The agent uses the beta advisor tool (Messages API, header `advisor-tool-2026-03-01`), where an executor model consults a stronger advisor model. `NUDGE_TURN`, a constant in the application's own loop with a default of 2, names the assistant turn *before which* the reminder is injected. The append therefore happens after the previous turn, as in this Python:

```python
NUDGE_TURN = 2
# end of the loop body; turn counts from 1
if turn == NUDGE_TURN - 1 and not advisor_called:
    messages.append({"role": "user", "content": NUDGE_TEXT})
```

`NUDGE_TEXT` holds the reminder and `advisor_called` records earlier consults. At 2, the reminder typically arrives once the executor has oriented on the task but before it has committed to an approach.